Daniel runs operations for an online bookshop whose product-description tool calls the Claude API. His only check on activity is the card statement, so a stolen credential could be in use for weeks before he noticed anything odd.

The Claude Console has two pages suited to a closer watch, and Anthropic recommends reviewing both regularly for an account's API keys. One is the Logs page, at platform.claude.com/logs. The other is the Usage page, at platform.claude.com/usage. Monitoring matters because an API key is a digital key to the account, and anyone who gets hold of it and uses it incurs charges on the owner's behalf. Daniel can replace his wait for the statement with a recurring habit of opening the Logs page and the Usage page in the Console and looking over what his keys have been doing.